**Q: Invoice extraction on the Claude API, and Claude rambles before giving the values. What are my options for tightening it up?**

Give it an output shape. The simple version is describing the shape in the prompt, ideally with an example of a finished answer; Claude then stops narrating its way to the result, and fewer output tokens means an earlier finish.

If the extraction runs as an agent, there's a tighter option: define a tool that Claude calls to submit its final answer, and make that tool's schema the output you want.

Either route can go too far. A shape with no room for, say, a note about an ambiguous line item can cut content the task needs. Validate the shape on your eval, the test tasks that score quality, before shipping it.